**A host with no reload line in its proxy log**

Imagine two Docker Compose hosts on a Claude Enterprise MCP tunnel during a certificate authority (CA) change for a supplied server certificate. One logs `TLS certificate reloaded` after the new files arrived; the other shows no such line. You cannot proceed until the second host also qualifies, and it does so if its containers are created again after the copy. Containers recreated before the files were copied do not meet the condition.